An engineer at a language-tutoring company calls Claude through Microsoft Foundry and wants to know whether the shutdown dates Anthropic publishes concern him or only people who use the Claude API directly.

They concern him. The dates on Anthropic's model deprecations page apply to all Anthropic-operated platforms, of which there are four:

- the Claude API
- Claude Platform on AWS
- Claude Models on Google Cloud (Anthropic managed)
- Microsoft Foundry

The dates are not always identical across the four. Where one of these platforms has a different date for a model, the deprecations page states that date alongside the platform's name. The engineer should therefore find his model's retirement date, the day after which he must no longer depend on it, and then check whether a separate date is given for Microsoft Foundry. If none is given, the general date applies to his tutoring product.